**The whole-file rewrite and what it costs on Claude Fable 5.1**

A whole-file rewrite replaces an entire text file where a targeted edit would have altered only the relevant part. Claude Fable 5.1 chooses it more readily than Claude Fable 5 does, even for small changes. The finished file is usually the same under either method, so the penalty lies in extra output tokens and extra time. Two cases escape that penalty: the file is short, or most of its content is changing anyway.